**The three verdicts of a vault credential validation probe**

A validation probe on a Managed Agents vault credential in the beta Claude API ends in one of three overall verdicts. The result is not a simple pass or fail, because `"unknown"` is a possible value alongside `"valid"` and `"invalid"`. Code that branches on the verdict therefore has three strings to handle. The type that holds this verdict is named `BetaManagedAgentsCredentialValidationStatus`.